**`~/.claude.json` on network home directories (Claude Code 2.1.318)**

`~/.claude.json`, the settings files and the stored login survive saves better on shared network home directories as of Claude Code 2.1.318. They are less often deleted, briefly emptied, or replaced by a near-empty or older copy. The release also made sessions on network file systems look again when the configuration file is wrongly reported as missing, so fewer sessions start without the user's MCP servers and trusted folders.